**How to start an AI impact assessment in claude-for-legal**

A lawyer who types "run an AIA" or "generate an AIA" (AIA meaning AI impact assessment) is using one of the intended trigger phrases, as is someone who writes "impact assessment for", "assess this AI use case", "we need to document this AI system" or "AI risk assessment for X". A conditional triage result is another intended entry point. All of these lead to the `aia-generation` skill of Anthropic's ai-governance-legal plugin, which can also be called directly with a system description or a triage result:

```
/ai-governance-legal:aia-generation "AI résumé screening for HR"
```